**`scope.type` in the Claude apps gateway spend limits API**

`scope.type` says who a spend cap covers, and it takes three values. `user` targets one developer by their OpenID Connect (OIDC) `sub`, the stable user ID assigned by the identity provider (IdP), passed as `scope.user_id`. `rbac_group` targets an IdP group by name, passed as `scope.rbac_group_id`. `organization` is the org-wide default. A Claude apps gateway accepts all three values, whereas Anthropic's public `POST` is user-only today.

```json
{"scope": {"type": "rbac_group", "rbac_group_id": "contractors"}, "amount": "10000", "period": "daily"}
```